Over the weekend, reviewers left notes all over a migration overview that Tomás, a backend engineer, had published from Claude Code as an artifact, which is a live page hosted on claude.ai. He doesn't want to retype each note into his terminal. With Claude Code v2.1.221 or later, he can give Claude the artifact's URL and ask for the comments in the same prompt as the work to be done:

```text
Read the comments on https://claude.ai/code/artifact/5fbea6f3-... and make the changes the commenters ask for.
```

One condition applies to older installs: before Claude Code v2.1.326, Claude needs feature-flag fetching turned on to read or watch artifact comments. Reading comments also differs from answering them, because Claude can reply to or resolve only a thread that Tomás activated.